A support bot for an online furniture store started formatting refund replies differently one afternoon. The developer had deployed nothing. It turned out that a colleague had uploaded a draft revision of the bot's refund instructions to try an idea.

The refund instructions are an Agent Skill uploaded through the Skills API on Claude Platform, and the bot's requests left out `version`. When `version` is omitted, requests use the latest version of the Skill. A new version uploaded by anyone in the workspace therefore changes what production agents run, immediately.

Production requests should pin each Skill to a specific version. The developer sets `version` to the reviewed release for every Skill that the bot uses. A colleague's later upload then leaves the live bot on its pinned version until the team decides to promote the new one.